Seeing old numbers right after changing a Claude workspace's rate limits doesn't mean the change was lost. The listing can trail the write, so the entry returned by the write itself is the place to check the new values. Traffic trails too: requests stay under the previous limits until the change takes effect, which happens within about an hour. Both delays apply to the workspace update endpoint of the Rate Limits API, part of the Admin API, which Claude Platform on AWS does not support.